The front desk of a veterinary clinic uses an intake bot written in Python. Its developer has started keeping each conversation on the server between turns, and she asks whether the opt-in flag is needed once, at the start, or every time.

The feature is message threads, a beta on the Claude API, and the answer is every time. When requests are built by hand, the create request that opens the thread and each continue request after it carry the beta header `message-threads-2026-08-12`. The Python SDK sets it through `betas`:

```python
import anthropic

client = anthropic.Anthropic()

first = client.beta.messages.create(
    model="claude-opus-5-6",
    max_tokens=1024,
    system="You collect appointment details for a veterinary clinic.",
    messages=[{"role": "user", "content": "My cat is due for a checkup."}],
    thread={"type": "create"},
    betas=["message-threads-2026-08-12"],
)
```

The whole set of betas in the `anthropic-beta` header is fixed for the thread. Adding or swapping another beta on a later turn returns a 400 error with the code `thread_fingerprint_mismatch`.